The Regulatory Source Catalog is the file `source-catalog.md` in Anthropic's claude-for-legal GitHub repository, kept at `regulatory-legal/skills/reg-feed-watcher/references/`. It is a starting catalog for the reg-feed-watcher skill of the regulatory-legal plugin. The catalog supplies the options, and the plugin's cold-start interview configures which of them are actually watched. Its URLs were verified as of May 2026. Because feed URLs change, the catalog advises verifying an entry if it stops returning results.